**Q: My worry with a tool that "enforces" brand voice is that everything comes out sounding identical. Won't Tribe AI's Brand Voice plugin make my LinkedIn posts read like enterprise proposals?**

That isn't how the README describes it. Enforcement in the Brand Voice plugin for Claude Cowork follows the principle that voice stays constant while tone flexes by context. Three things adapt automatically: formality, energy and technical depth. The README names cold emails, enterprise proposals and LinkedIn posts as contexts that get different treatment on those three dimensions. So a LinkedIn post and a proposal produced with `/brand-voice:enforce-voice`, the plugin's enforcement command, are meant to share the same underlying voice while differing in how formal, how energetic and how technical they are.